**Roots and sampling: deprecated MCP client features**

Roots and sampling are two Model Context Protocol (MCP) client features that were deprecated as of protocol version `2026-07-28` and are scheduled for removal. New implementations should use alternatives. In place of roots, they should pass directories or files through tool parameters, resource URIs, or server configuration. In place of sampling, through which completions were requested via the client, they should integrate directly with LLM provider APIs.